A PHP developer maintains a hotel booking chat where Claude calls an availability tool. After one reply switched to a backup model midway, she inspects the saved turn and wonders which leftovers she has to delete before sending the conversation again.

The Claude PHP SDK's `RefusalFallbackMiddleware` (beta) retries refused requests on a list of models and marks handovers with `fallback` blocks. Its history cleanup is partial. It removes the `fallback` blocks themselves, and on streaming requests it also drops unanswered `tool_use` blocks from a turn that has a `fallback` block.

The rest falls to her code. The C#, Go and Java middleware remove, before the last `fallback` block, thinking blocks, `connector_text`, every `tool_use`, and each `server_tool_use` with no result. Whichever of those the PHP middleware leaves in place, she should omit when she builds the request.